The vendor-agreement-review skill in the commercial-legal plugin (anthropics/claude-for-legal) has a fallback for when the practice profile, the plugin's CLAUDE.md config file, is missing or still contains placeholders. It tells Claude to present two choices. The user can run `/commercial-legal:cold-start-interview`, which the skill describes as taking 2 minutes, to configure the profile. Or the user can say "provisional" and receive a review against generic defaults, with every output tagged `[PROVISIONAL — configure your profile for tailored output]`.